**Design note: testing that a resumed reviewer both remembers and looks again**

A scheduled review agent built on the Claude Agent SDK for Python can carry its earlier pass forward by resuming a session. The Claude Cookbook recipe "Build a scheduled repository reviewer" tests two properties of that design: the agent recalls its prior review, and it inspects the repository as it stands now.

*Test inputs.* In deployment, a change between cycles either fixes a reported finding or introduces an unseen problem, so the recipe makes one of each. It adds a zero guard to `app/math_utils.py`, which fixes a first-run finding. It also creates `app/retry.py`, whose retry loop has no limit. The first run never read that file, so a follow-up that reports the loop cannot be answering only from files it already knew.

*Follow-up configuration.* The second run passes the first run's `session_id` as the `resume` option and requests the follow-up schema. Its prompt begins by telling the agent to list the repository's files again. Omitting that instruction lets a resumed agent answer from its earlier reads and miss the new file.

*Evidence of memory.* The code prints a `RESUME-LINK` line with three fields:

- `same_session` shows that both runs share one session, so the resume itself worked.
- `prior_review_id_echoed` shows that the follow-up named the first review's id.
- `recalled_findings` counts the first run's finding ids that were carried back.

All three holding means the reviewer answered from the review it had already done. A failure in any of them produces a `RESUME-LINK-BROKEN` marker on a separate line.

*Evidence of the fix.* The follow-up's structured reply has a `resolved` list of previous finding ids that no longer apply, which is where the zero-guard finding should appear.